**Q: What endpoint does the Windsor.ai for Local Business plugin connect to, and what is the connector called?**

The connector is named Windsor Local Business, and it connects to `mcp.windsor.ai`. It comes included with the Windsor.ai for Local Business plugin in the Claude marketplace, alongside the plugin's skills, slash commands and its `local-business-analyst` agent. Note the small difference in naming: the plugin is Windsor.ai for Local Business, while the connector inside it is Windsor Local Business. Signing in to the Windsor.ai MCP server is part of setup, which the plugin's `local-business-get-started` skill handles.